# Code review: a cleanup script for Claude Tag credentials

The script under review removes a Bundle credential through the Delete Bundle Credential endpoint, a beta endpoint in the Claude API's organization Claude Tag API.

```bash
curl https://api.anthropic.com/v1/organizations/claude_tag/bundles/$BUNDLE_ID/credentials/$CREDENTIAL_ID \
    -X DELETE \
    -H 'anthropic-version: 2026-10-21' \
    -H 'anthropic-beta: experimental-claude-tag-2026-10-21' \
    -H "Authorization: Bearer $ANTHROPIC_API_KEY"
echo "Secret revoked, effective immediately"
```

**The request is correct.** The URL, the DELETE method and the bearer token are all right. Both `anthropic-version` (a string) and `anthropic-beta` (an array of AnthropicBeta values) are optional headers on this endpoint, and the values `2026-10-21` and `experimental-claude-tag-2026-10-21` match Anthropic's own example.

**The message is wrong about revocation.** Deleting the credential does not revoke the secret at the service. The line should say that the credential was deleted from the Bundle and that revocation at the service is still outstanding.

**The message is also wrong about timing.** Claude Tag stops sending a deleted credential within about a minute, so "immediately" overstates the result.

**Failures go unnoticed.** The `echo` runs whatever the API answered. The script should inspect the response body, where `error.details.error_code` names any endpoint-specific error. For example, the endpoint can answer HTTP 409 with the code `slack_channel_set_up_settings_conflict`, and the script as written would still print a success message. The Claude API's general HTTP errors are possible too, so the error branch needs a default case for failures that match no endpoint-specific code.